**Fuzzy matching can't tell that two quite different names are the same person. Does Claude handle that any better in a knowledge graph?**

It can, because it uses context as well as spelling. In the Claude Cookbook knowledge graph pipeline, entity resolution (merging the different names, or surface forms, of one entity into a canonical node) is a prompt to `claude-sonnet-5-5`. The model clusters surface forms using the descriptions produced during extraction as context.

With those descriptions, it catches cases like "Edwin Aldrin" → "Buzz Aldrin", which string similarity misses entirely. Sonnet is chosen for this stage because resolution requires weighing conflicting evidence across documents. On large entity sets, group candidates into blocks of 50–100 before sending them to Claude.